**Status of Claude Code agent teams**

Agent teams, the Claude Code feature in which a lead session coordinates several teammate instances, are experimental. They are disabled by default, so they must be turned on by setting `CLAUDE_CODE_EXPERIMENTAL_AGENT_TEAMS=1` in settings.json or in the environment. Three areas have known limitations: session resumption, task coordination, and shutdown behavior.